A game studio generates character dialogue with Claude and keeps a separate workspace for experiments. One developer maintains a script that adds up token counts and disables the experiments once they seem too expensive.

Claude Platform on AWS offers spend limits for this job. A user with the Admin role in the Claude Console can set monthly limits below the usage tier's spend cap, expressed in US dollars at list prices. The page is `platform.claude.com/spending/spend-limits`, and a limit needs at least one email recipient first.

- For the whole studio, go to **Organization limit** and click **Set limit** or **Adjust limit** next to **Monthly spend limit**.
- For the experiments alone, go to **Workspace limits**, pick the workspace from the dropdown menu, and click **Set limit** or **Adjust limit** next to **Monthly spend limit**.

The workspace limit replaces the script.